**I run Claude Code demos with `IS_DEMO`, and lately it asks whether I trust the folder. How do I get rid of that?**

That prompt came with Claude Code 2.1.341 (December 9, 2026), which changed both demo mode (`IS_DEMO`) and background sessions to ask for folder trust. To skip it, mark the project as trusted in `~/.claude.json` by setting `projects["<path>"].hasTrustDialogAccepted` to `true`:

```json
{
  "projects": {
    "<path>": {
      "hasTrustDialogAccepted": true
    }
  }
}
```

Replace `<path>` with the project's folder path. On Windows, write that path with forward slashes (`/`) rather than backslashes. The same entry skips the prompt for background sessions in that folder.